`name` and `description` on a roster agent in Claude Managed Agents (beta) are written for the coordinator, the agent that chooses whom to spawn in a multiagent session. They should state what the agent is good at and what to hand it, and each name must be unique across the roster. A Python SDK example:

```python
test_writer = client.beta.agents.create(
    name="Test writer",
    description="Writes and runs tests. Give it the module path, the behavior to pin down, and the test command; it adds test files, runs them, and reports results with output.",
    model="claude-sonnet-5-6",
)
```